Before trusting an automated search for a proof, a journal referee who dabbles in graph theory wants to know what stops a flawed argument from being accepted, and what happens when one step refuses to yield. In `/math-proof:siege`, the multi-agent skill of Anthropic's math-proof plugin for Claude Code, a judge sub-agent sets a goal and worker sub-agents answer its questions. When a worker's answer contains a complete proof or disproof of that goal, two more workers check that exact text line by line before the judge concludes. If the opening rounds do not get there, later rounds send more workers per round, most of them aimed at the one step the proof still lacks. The final file, `proof.md`, has a Status section that says plainly what is and is not proved, so an incomplete result is labelled as such.